A prompt evaluation report is the detailed output that most evaluation frameworks generate to show how each test case performed. Claude Academy's course Claude with Google Cloud's Vertex AI lists three things that such reports typically include. Individual test case results show exactly what the model produced. A scoring breakdown explains why certain outputs scored poorly. Reasoning gives feedback on what is missing or incorrect.